**I set `limit=50` on the effective spend limits call and got more than 50 rows back. Is the parameter being ignored?**

It's working as designed: `limit` counts members, not rows. The Claude API's List Effective Spend Limits endpoint (`GET /v1/organizations/spend_limits/effective`, beta, Claude Enterprise organizations only) paginates by member and emits a row per period for each one. All of a member's period rows stay together on one page, so 50 members can produce more than 50 rows.

The parameter accepts values from 1 to 1000 and defaults to 20 members per page when you leave it out. A practical benefit is that you can process each page on its own, since no member's periods will continue onto the next page.